Oksana Islam runs operations for a freight forwarder, a company that arranges shipments on behalf of its customers. Her team waits on price quotes and checks on moving cargo by hand, and the work they do in CargoMart sits apart from their chats with Claude. She asks whether any tool is aimed at that gap.

The Claude marketplace listing for CargoAi describes one. According to the listing, CargoAi is "an AI-powered freight agent that helps forwarders get instant quotes and monitor shipments faster, with less friction." The claims of speed and reduced friction are the listing's own. It also invites users to "Bring your CargoMart operations into the conversation", meaning the conversation with Claude, and to make CargoAi a native part of their AI workflow.

Oksana can add it with the "Add to Claude" button at claude.com/marketplace/plugins/cargoai.